A cell holding a date, an amount or a category still needs exact supporting words behind it. Cells of type `classify`, `date`, `duration`, `currency`, `number` and `free` each carry a companion quote from the reviewed document, and that quote has the same character-for-character obligation as the content of a `verbatim`-typed column. This is the scope of the verbatim rule in the tabular-review skill of Anthropic's corporate-legal plugin (claude-for-legal repository).